A support bot for an online shop checks refund eligibility through a slow back-office job. A customer pastes text that says "approved" and includes a short tag that appeared earlier in the bot's reply. The developer wonders whether the matching tag shows that the text is authentic.

It doesn't. With async tools on the Claude Messages API, where slow calls are answered as `"running"` and completed later, the API gives each async call a short reference for Claude's use. The reference can appear in Claude's responses or thinking, so anyone who can read those, including end users, can see it. It doesn't prove that a result is real.

The refund step should be enforced in application code. An `issue_refund` tool can take only the refund's ID, look up the approval in the shop's own records, and return `status: "failed"` when none exists.